When Claude Code can't load an organization's server-managed settings but an earlier fetch succeeded and left settings in the cache, the session still runs under a policy. Claude Code applies the cached copy, leaving out the withheld environment variables. A user can recognize this outcome from the "Remote managed settings failed to load" warning, whose line then reads `using cached policy`.